**Don't null out fields in a Code Mode redaction hook**

*To be thorough, my hook sets `stdout` and `stderr` to `null` and drops `code` from `updatedToolOutput`. Less data is safer, isn't it?*

It's the opposite. Breaking the expected shape can give Claude the unredacted output. In Claude Code's experimental Code Mode, where the `REPL` tool runs JavaScript that Claude writes, your `PostToolUse` hook returns a changed copy of `tool_response` as `updatedToolOutput`. That copy needs `code`, `stdout`, and `stderr` present as strings. The `error` field may be a string or left out altogether. To hide text, swap in another string:

```json
{
  "code": "(await $`cat notes.txt`.text())",
  "result": "deploy token: REDACTED",
  "stdout": "",
  "stderr": "",
  "toolsUsed": ["Bash"]
}
```